**Briefing: MCP Tools in the `anthropic_beta_agent` Terraform Resource**

The Anthropic Terraform provider, which is in public beta and may have breaking changes, manages an Anthropic organization and its Claude Managed Agents resources as code. Its `anthropic_beta_agent` resource represents one Managed Agents agent. An agent can connect to MCP servers listed in its `mcp_servers` attribute, and the tools from each server are configured by an `mcp_toolset` entry in the `tools` list.

One `mcp_toolset` entry covers one server and has three attributes, all optional in the schema:

- `mcp_server_name` identifies the server. It is a string of 1-255 characters and must match a server name from the `mcp_servers` array.
- `default_config` holds the default configuration for all tools from that server.
- `configs` is a list of per-tool configuration overrides.

The link between the two lists is checked from the other side as well. Every server in `mcp_servers` must be referenced by an `mcp_toolset` in `tools`, and unreferenced servers are rejected.

Within `configs`, each entry has one required attribute, `name`, which gives the name of the MCP tool to configure in 1-128 characters. An entry can also set `enabled`, a Boolean, and `permission_policy`. Either one, when set, overrides the matching `default_config` setting for that tool.

An agent that already exists can be brought under Terraform management by its agent ID:

```shell
terraform import anthropic_beta_agent.example_beta_agent '<agent_id>'
```

Here `anthropic_beta_agent.example_beta_agent` is the resource address in the configuration, and `<agent_id>` stands for the ID of the existing agent.